Anika's Model Context Protocol (MCP) server exposes two things: a live queue-status resource that is out of date the moment it is read, and a prompt list that holds steady through the day. She wants clients to treat them differently.

The `ttlMs` field from MCP proposal SEP-2549 (created 2026-04-09, Final) has two cases that fit:

- With `ttlMs` set to 0, the response SHOULD be considered immediately stale, and the client MAY re-fetch every time the result is needed.
- With a positive `ttlMs`, the client SHOULD consider the result fresh for that many milliseconds after receiving the response.

Anika returns `"ttlMs": 0` on the `resources/read` result for the queue and `"ttlMs": 3600000` (one hour) on `prompts/list`. The hour is counted from the client's receipt of the response. The current MCP specification holds the authoritative wording.